**We already have a commitment with Anthropic. Can some of it go toward buying Grok Build?**

It can, provided your organization is eligible. Grok Build, an AI coding platform labeled "Powered by Claude", is available through Claude Marketplace, which is where it is bought. Its listing says that eligible customers can put a portion of their Anthropic commitment toward the purchase. Two qualifiers in that statement matter: it applies only if you are eligible, and it concerns a portion of the commitment. For next steps, the Grok Build listing on Claude Marketplace says: "Contact our team to find the right path for your organization."